**I'm always curious about people's setups. What devices did the Respiro founder actually work on, and did he ever use his phone?**

He did use his phone, though for the smallest share of his time. Kostiantyn Vlasenko, creator of the stress management iOS app Respiro, described his workspace in the Claude Code Day Zero Questionnaire, the founder questions in Anthropic's profile of May 1, 2026. He said he spent about 70% of the time on a MacBook connected to an external monitor, keyboard and mouse. Around 20% was on just the laptop, when he was away from home. The remaining share, about 10%, was from his phone, usually when he got an idea and didn't want to wait.